Everyone on Amara's data team sees the extra commands that their analytics vendor's server provides in Claude Code. On her laptop they're missing. She remembers setting some environment variables months ago.

Those commands are MCP skills, which are skills served by a Model Context Protocol (MCP) server. When they're missing, start with three checks: whether the setup is supported, the approval, and the log from this command:

```
claude --debug=mcp
```

Next, Amara runs `/status` inside Claude Code. It shows a **Features** row that names a variable, `DISABLE_TELEMETRY` in her case, though other variables can appear there. The variable is keeping feature flag fetching off. She unsets the variable named in the row, which turns feature flag fetching on, and then restarts Claude Code.